**Q: I'm new to operating self-hosted Claude Managed Agents on Kubernetes, and before we upgrade from 0.16.0 I have to point the sandbox dispatcher at a different address. Do I shut everything down first? And how would I know the new address actually works?**

Only part of the system gets shut down. Begin with the "Stop running work" procedure and follow it through step 3. That halts the dispatcher, which manages sandboxes, and the sandboxes themselves. Keep the servers running, since you need them for the test that comes next.

With the dispatcher stopped, set up the new address (or the new proxy, as the steps are the same) and read a session through it. A `200` response is your signal to proceed. On any other result, stay at this step until the read succeeds. The order matters because a dispatcher whose proxy or `ANTHROPIC_BASE_URL` changes while it runs can delete sessions' files.